Tomasz teaches technical writing and built a Claude Code plugin that reviews student READMEs. His test rubrics involve some nuance, and he wants a say in which model decides whether a reply passes.

In `claude plugin eval` (Claude Code v2.1.269 or later), the two grader types that need a verdict from a model, `llm` and `baseline`, send their check to a judge model. Unless told otherwise, that judge is the model Claude Code uses for background tasks. The `--judge-model` flag replaces it, and it accepts either `sonnet` or a full model ID:

```bash
claude plugin eval . --judge-model sonnet
```

Tomasz runs this from the plugin root. The other four grader types, `regex`, `tool_used`, `tool_order`, and `file_exists`, call no judge. Judge calls use his credentials and count against his plan's usage limits or API bill.